**Identifier prefixes compared: `slch_`, `slws_`, `C`, `G` and `T`**

In the `anthropic_beta_claude_tag_slack_workspaces` data source of the Anthropic Terraform provider (public beta), each workspace's `sources` object records the settings level behind each setting. Three of those levels, `slack_parent_channel`, `slack_workspace` and `slack_grid_channel`, have the same shape under `items.sources.environment_id`, `items.sources.guest_policy` and `items.sources.instructions`. They differ from one another in the kind of identifier they report.

| Level | Path to the value | Identifies | Starts with |
|---|---|---|---|
| `slack_parent_channel` | `slack_channel_id` | the parent channel | `slch_` |
| `slack_workspace` | `slack_workspace_id` | the workspace | `slws_` |
| `slack_grid_channel` | `slack.channel_id` | the channel, by Slack's identifier | `C` or `G` |
| `slack_grid_channel` | `slack.workspace_id` | the workspace the channel is in, by Slack's identifier | `T` |

The parent channel and workspace levels are flat. Each has one read-only string field. The parent channel's field is named `slack_channel_id`, with nothing in the name marking it as the parent; only the enclosing `slack_parent_channel` does that.

The Grid channel level goes one layer deeper. Its only member is a read-only nested attribute, `slack`, holding Slack's own identifiers for the channel under another workspace. Inside are two read-only strings, with example values `C0456EFGH` for `channel_id` and `T0123ABCD` for `workspace_id`.

A workspace is therefore named in two ways within `sources`. Under `slack_workspace`, `slack_workspace_id` gives the identifier beginning `slws_` and not the Slack one beginning `T`. Under `slack_grid_channel.slack`, `workspace_id` gives Slack's `T` identifier.